# The Slack Plugin for Claude Code and Cursor

Anthropic's knowledge-work-plugins repository on GitHub carries a Slack plugin in the folder partner-built/slack. The plugin holds the configuration needed to integrate Slack with two tools, Cursor IDE and Claude Code. With it in place, an agent can work directly in a Slack workspace from natural-language instructions, for example to search messages, send communications or manage canvases.

The plugin's capabilities come from the Slack MCP server, a remote server that Slack hosts at https://mcp.slack.com/mcp. The arrangement is remote only. The configuration points the agent at the hosted server, and a local installation of that server is neither required nor supported.

What the server offers falls into four groups:

- **Search** finds messages, files, users and channels, and it covers both public and private channels.
- **Messaging** sends messages, retrieves the history of a channel and gives access to threaded conversations.
- **Canvas** creates and shares formatted documents and exports content as markdown.
- **User Management** retrieves user profiles, including their custom fields and status information.

Two conditions must hold before setup begins. The first concerns the user's machine, which needs either Cursor IDE or the Claude Code CLI installed. The second concerns the workspace: the user needs access to a Slack workspace whose administrator has approved MCP integration. That approval is a hard requirement, and until the administrator grants it the feature cannot be used.